"The idea was signed off a month ago, so why hasn't it launched?" a finance director asks his marketing counterpart. He assumes that once the concept exists, the rest should take a day or two.

Anthropic's case study on Gradial, an AI platform for enterprise marketing execution, explains the delay. Between a marketing brief and a live campaign, enterprise teams face 20-plus operational steps. They include brief building, authoring, design, QA, asset tagging, stakeholder approval chains, and coordination across fragmented tools and agencies. The case study describes these workflows as highly bespoke, multiplayer and multidimensional, with fragmented context and many governance requirements. That web of steps can stretch campaign execution timelines to weeks and make the marketer's experience challenging. Gradial's agents target this operational work.